A first draft of slides or speaker notes may miss the mark, and the remedy is specific feedback. The presenter says exactly what should be different, whether that is a section to redo, a color scheme to alter or content to rearrange. Given a request of that kind in Claude.ai, Claude can regenerate the section, adjust the colors or restructure the material.